**Which header is optional when requesting project document metadata**

A request for a project document's metadata through the Claude API compliance endpoint `GET /v1/compliance/apps/projects/documents/{document_id}/metadata` has two listed headers to consider. One is a string carrying a version value such as `2026-10-21`, and its name is `anthropic-version`. The other is a string flagged as optional, and its name is `x-api-key`.